A DevOps contractor had the agent gateway working on her laptop. She moves it into a container for deployment, and it halts on startup with a complaint about the host.

The gateway is the HTTP mode of the TypeScript MCP server for Claude Managed Agents in anthropics/claude-quickstarts (`managed-agents/mcp-server-typescript`). It stops with `FATAL: HOST=… is not loopback, so ALLOWED_HOSTS is required` when `HOST=0.0.0.0` is set, and the Docker image sets exactly that. The server accepts only `Host` headers it was told about: the loopback names by default, or the names in `ALLOWED_HOSTS`. Once the server listens beyond loopback, that list is required. The fix is to name the public hostname of the deployment in `ALLOWED_HOSTS`.